**Q: I saved the Claude Team plan prices in a spreadsheet a while back. Can I count on those staying the same for my forecasts?**

No, they aren't fixed. Claude Team plan prices and the plans themselves are subject to change at Anthropic's discretion. That caveat covers the numbers in the Claude Help Center's billing examples too, such as $25 per Standard seat on a monthly plan, which reflect US monthly prices without taxes. Before you rely on the spreadsheet for a forecast, refresh it against claude.ai/upgrade, which shows current pricing for your location, since price, currency, and tax handling also differ from region to region.